**Legacy HTTP wrapper for the Claude API: what do I add for tracing?**

*We inherited a C# wrapper that builds its own requests to the Claude API, and replacing it isn't on the roadmap. I want the API spans attached to our OpenTelemetry traces anyway.*

Inject the active span's trace context into the request headers yourself. This is the approach for raw HTTP or any client other than the Anthropic SDK. `TraceContextPropagator` and `PropagationContext` come from `OpenTelemetry.Context.Propagation`, and `Activity` comes from `System.Diagnostics`:

```csharp
new TraceContextPropagator().Inject(
    new PropagationContext(Activity.Current?.Context ?? default, Baggage.Current),
    request,
    (carrier, key, value) => carrier.Headers.Add(key, value));
```

`Activity.Current?.Context` supplies the active span's context and falls back to `default` when no activity is current. `request` is the outgoing request, and the lambda adds each key and value to its headers. Run this inside your span, before sending.